**How a reviewer sees suggestion status in the text**

Amber means pending, green means approved, and a faded red means rejected. These colors appear as a left border on document lines that carry a review suggestion, so status shows up directly in the numbered, full-length text. To reach the line that a suggestion concerns, the reviewer clicks its card and the document scrolls there. This behavior belongs to the left document panel specified by the document-critique template of Anthropic's playground plugin.